**A single user prompt, sent from C#**

Three values make up a minimal Claude API request in the Anthropic C# SDK: a token limit, a list with one user turn, and a model. Below, the limit is 1024, the turn is a `UserMessageParam` whose `Content` is the prompt, and the model is `Model.ClaudeOpus5_6`. Both `using` lines are part of the setup.

```csharp
using Anthropic;
using Anthropic.Models.Messages;

AnthropicClient client = new();

MessageCreateParams parameters = new()
{
    MaxTokens = 1024,
    Messages = [new UserMessageParam { Content = "Write a haiku about rain" }],
    Model = Model.ClaudeOpus5_6,
};

var message = await client.Messages.Create(parameters);
```

The awaited method that actually sends those values is `client.Messages.Create`.